**Reviewing providers before a perimeter admits any sender**

When a perimeter rule lets anyone send tokens to the workload identity pools in a project, each pool's provider decides which of those tokens are accepted. An admin setting up a Google Cloud identity for Claude Tag should therefore verify that the provider created for Claude carries its attribute condition, and that no other provider in the project accepts untrusted tokens. Both reviews come ahead of creating the VPC Service Controls ingress rule for Claude's token exchange, the one that allows `ANY_IDENTITY` on `sts.googleapis.com`.